`expectedResource` is an option of `requireBearerAuth`, the Express bearer-token check in the Model Context Protocol (MCP) TypeScript SDK v2. Its value, the server's URL, is compared with the `resource` field of the `AuthInfo` that the token verifier returns. Only tokens issued for this server are accepted, and a token meant for another service is refused.

```typescript
const serverUrl = new URL("https://mcp.example.com/mcp");
const requireAuth = requireBearerAuth({ verifier, requiredScopes: ["mcp"], expectedResource: serverUrl });
```